**`thinking` block signatures with Resumable Messages**

A `thinking` block, which holds Claude's thinking output, can be incomplete when a turn pauses under Resumable Messages, the Claude API beta enabled with the `resumption-2026-10-08` header. While the block is incomplete, it has no signature. The signature is delivered when the block completes, so code that handles paused responses shouldn't expect one on a `thinking` block that is still unfinished.